Jonas develops on a Windows PC. One Claude Code session runs in native Windows, another inside WSL 2, and he can't work out why Claude in one never manages to pass a note to the other. His teammate has the same trouble between a session inside a container and one on the host.

Both have hit boundaries of Claude Code's cross-session messaging, the feature that lets Claude send text between your sessions. A session inside WSL 2 and a native Windows session on the same computer can't reach each other. Neither can a session inside a container and a session on the host.

Two sessions inside the same container can still message each other, including on a self-hosted runner, so the teammate can start both in that container. Messaging requires v2.1.224 or later on macOS and Linux (WSL 2 included) and v2.1.234 or later on native Windows.